Enabling features at the organization level is a late step in Claude Enterprise role-based permissions setup. For any feature to be controlled per group, go to its settings page in Organization settings (for example, Organization settings > Cowork) and turn it on. Do this only after roles, groups, and member migration are complete. That order ensures custom role capabilities are already in place, leaving no window in which unauthorized members could access the feature. Enabling features at this level requires the Owner role.